**A `tool_use` block named `bash`**

A `tool_use` block whose `name` is `bash`, in a Claude API response with `stop_reason: "tool_use"`, is a call to the bash tool (`bash_20250124`). It tells the application that a shell command is waiting to be run. Asked to list Python files in the current directory, `claude-opus-5-6` might return:

```json
{
  "type": "tool_use",
  "id": "toolu_01A09q90qw90lq917835lq9",
  "name": "bash",
  "input": {
    "command": "ls *.py"
  }
}
```

The application takes the string from `input.command` and executes it in its bash session.